**Q: I've always merged semantic and keyword results in my own code after two queries. Is that still how to do it for a Claude Managed Agent on MongoDB?**

On MongoDB 8.0 or later, the database can do the merge. The Claude Cookbook's MongoDB Atlas example for Claude Managed Agents uses the `$rankFusion` stage, which runs a vector pipeline and a full-text pipeline server-side and combines them by reciprocal rank into one result set. There is no client-side merging and no second round-trip. The Python builder `build_rank_fusion_pipeline` takes a query embedding, a text query and a result count `k`:

```python
query_doc = coll.find_one({"transaction_id": "txn-review-struct"})
qvec, query = query_doc["embedding"], "structuring: cash deposit just under the threshold"
hits = list(coll.aggregate(build_rank_fusion_pipeline(qvec, query, k=3)))
```

Servers older than 8.0 do not have `$rankFusion`.